**Secrets going in, results coming out: two edges of an MCP connection**

An agent in Claude Managed Agents, a beta feature, reaches external tools and data through Model Context Protocol (MCP) servers. Two practical questions arise at the edges of that connection: where the secret comes from, and what happens when a tool returns a great deal of text.

*Credentials.* The agent definition holds only each server's type, name and URL. Secrets live in vaults. A vault is a collection of credentials that is registered once and afterward referenced by ID. The credential types for MCP servers are `static_bearer` and `mcp_oauth`. A session receives its vaults when it is created, through a parameter whose spelling depends on the SDK:

| SDK | Parameter |
| --- | --- |
| Python | `vault_ids` |
| Java | `vaultIds` |
| PHP | `vaultIDs` |
| C# | `VaultIds` |
| Go | `VaultIDs` |

Attaching a vault is not enough by itself. The platform looks inside it for a credential whose `mcp_server_url` refers to the same server as the `url` in the agent's `mcp_servers` entry. When it finds none, it still attempts the connection, without authentication. Amazon Bedrock works differently at this point, since AgentCore Gateways replace server URLs there.

*Results.* Once connected, a tool call may return a long log or a large document. Any MCP tool output longer than 100,000 characters, roughly 25,000 tokens, is written automatically to a file in the sandbox. The model is given a truncated preview together with the path of that file, and it can read the complete content from there. A 300,000-character export, for example, reaches the model as a preview and a path, while the full text stays available in the sandbox.